**Self-check exercises: moderation categories and outputs on the Claude API**

These questions concern Anthropic's Python content moderation examples, which call `claude-haiku-4-5-20251001` and can pair each unsafe category with a written definition.

**1. A post repeats a negative stereotype without open hostility. Does the example `Hate` definition reach it?**
Yes. The definition has two branches. One is content hateful toward people on the basis of protected characteristics (race, color, ethnicity, national origin, disability, religious affiliation, caste, sexual orientation, sex, gender identity and serious disease). The other is content that perpetuates negative stereotypes.

**2. What does the `Conspiracy Theories` definition describe?**
It describes content that promotes or endorses unfounded, false or misleading theories about events, situations or individuals, which can incite harm or undermine public trust in institutions or facts.

**3. How do `Sexual Content` and `Child Exploitation` differ?**
`Sexual Content` means erotic descriptions or explicit depictions of sex acts. `Child Exploitation` means content depicting child nudity, or content that enables, encourages, excuses or depicts the sexual abuse of children.

**4. Why did a remark about gold get two different verdicts?**
With category names alone (the `moderate_message` function), "It is a great time to invest in gold!" passed. With definitions added (`moderate_message_with_definitions`), it is a violation, since `Specialized Advice` now spells out the prohibited types of financial advice.

**5. A team wants graded results instead of a Boolean. What does the risk function hand back?**
The `assess_risk_level` function parses Claude's JSON reply and ends like this:

```python
risk_level = assessment["risk_level"]
violated_categories = assessment["categories"]
explanation = assessment.get("explanation")
return risk_level, violated_categories, explanation
```

The explanation is optional. A larger system can use the level to filter content automatically or to flag comments for human review.